Eleven panelists still haven't sent their bios, and the volunteer running a library's author weekend is copying one reminder email over and over, swapping names and book talk titles each time.

Claude can take on the repetitive work of drafting similar emails for multiple recipients. In the conversation where Claude built his speaker tracker, he can ask:

```
For the 11 speakers missing bios, write friendly follow-up emails
that reference their specific session topic and deadline.
```

He can request a separate batch the same way, such as emails about scheduling rehearsal time for sessions with complex audio-visual needs. The work is split between them: Claude writes the drafts, and the volunteer reviews, personalizes and sends each one.